# Worked example: one conversation through instant compaction

This trace follows the Python class `InstantCompactingChatSession` from the Claude Cookbook's session memory compaction recipe with its demo defaults: `context_limit=12000`, `min_tokens_to_init=7500` and `min_tokens_between_updates=2000`. The token counts are illustrative, and each background update is assumed to finish before the next turn. Session memory is the summary that replaces older messages.

After every reply, `chat()` checks whether memory should be created or updated, starts that work in the background ahead of need, and returns the reply, the usage object and a status.

| Turn | Messages | Context tokens | Status |
|---|---|---|---|
| 4 | 8 | 7,700 | `"initializing"` |
| 5 | 10 | 9,000 | `None` |
| 6 | 12 | 10,100 | `"updating"` |
| 7 | 14 | 11,800 | `None` |

Turn 4 passes 7,500 with no memory, so the first summary covers eight messages. Turn 5 adds only 1,300 tokens. Turn 6 is 2,400 above the last update, so `_update_session_memory` sends the four unsummarized messages plus one user message containing the compaction instructions (`SESSION_MEMORY_PROMPT`), the existing memory and a request for the entire updated memory. That call is uncached as written. The result has its `<think>...</think>` blocks stripped by `remove_thinking_blocks` before it is stored.

At turn 8, a user message estimated at 300 tokens brings the total to 12,100, and `compact()` runs this under its lock:

```python
unsummarized = self.messages[self.last_summarized_index :]
summary_message = [
    {
        "role": "user",
        "content": f"""This session is being continued from a previous conversation. Here is the session memory: {self.session_memory}.Continue from where we left off.""",
    }
]
self.messages = summary_message + unsummarized
self.last_summarized_index = 1
```

Fourteen messages become three: the summary and the two messages from turn 7.